Waiting until every declared phase has reported in could leave a client waiting forever on a dynamic workflow run in Claude Managed Agents (beta). A run can complete with some entries of its `phases` list never started, and no event marks those entries. Phases that do send events reveal only when they were open, with no word on whether their work got done. For the run's outcome, the client reads the end event, which is `workflow_run.status_ended`.